Progress updates are the approach to adopt on Claude Opus 5.6 if your application forced status messages on an older model. For Messages API code that currently runs on Claude Opus 4.1, Claude Opus 4.5 or Claude Opus 4.6, look for any forced status messages during the migration and swap them out for progress updates.